# Worked Example: A Component View Meeting in React

A developer wants a Zoom meeting embedded inside a React page and picks Component View, the embeddable mode of the Zoom Meeting SDK for Web. The zoom-meeting-sdk-web skill in the partner-built Zoom plugin supplies a production-ready pattern, which addresses gotchas that the skill found in Zoom's official samples.

The first step creates the client once. Calling `createClient()` in the component body would run it again on every render, so the client lives in a ref. The container also gets a `useRef<HTMLDivElement>` in place of `getElementById`, and `useState` for errors keeps failures from passing silently.

```tsx
import ZoomMtgEmbedded from '@zoom/meetingsdk/embedded';

const clientRef = useRef<ZoomClient | null>(null);
const containerRef = useRef<HTMLDivElement>(null);
const [isJoining, setIsJoining] = useState(false);
const [error, setError] = useState<string | null>(null);

useEffect(() => {
  if (!clientRef.current) {
    clientRef.current = ZoomMtgEmbedded.createClient();
  }
}, []);
```

Joining happens in a `useCallback` function. It POSTs `{ meetingNumber, role: 0 }` to the backend's `/api/signature` endpoint, reads `signature` and `sdkKey` from the response, and then awaits two calls:

```tsx
await clientRef.current.init({
  zoomAppRoot: containerRef.current,
  language: 'en-US',
  patchJsMedia: true,
  leaveOnPageUnload: true,
});

await clientRef.current.join({
  signature,
  sdkKey,
  meetingNumber,
  password,
  userName,
});
```

Both calls and the fetch sit inside try/catch/finally. The catch block stores the error message, or `'Failed to join'` when the thrown value is not an `Error`, and the finally block resets `isJoining` to false.

One detail deserves a check when code is copied from a Client View project. Component View spells the field `password`, all lowercase, whereas the full-page Client View expects `passWord` with a capital W.